Sorting by score felt efficient. A developer improving a Claude-powered insurance-claim classifier ranked the baseline results, meaning the scores of the unmodified app, and put the bottom twenty cases in the pile to study.

Hill-climbing on an eval calls for a different draw. The train set (cases whose transcripts the analyzer reads to propose changes) and the test set (cases it never opens) are split at random, stratified by `tags[0]`, the first tag on each case. Baseline score is never the criterion. A train slice chosen for low scores shows the analyzer nothing but pathological cases, so its changes get tuned for the tail. Those cases also regress toward the mean on a re-run anyway, whether or not a change helped. The developer should discard the ranked pile and redraw randomly, stratifying on the first tag.